An engineering lead, Jonas, wants his list of Claude conversations in VS Code to show only what is live right now, without ticking several boxes each morning. The **Active** filter in the Claude Code VS Code extension's sessions list, in the Activity Bar, does that on Claude Code v2.1.271 or later.

He turns on the **Active** toggle at the top of the list. If the toggle isn't visible, he clicks the funnel icon and checks **Active** in the **Filter by status** menu. The list then shows only sessions that need his input, are working, or are unread, plus the session in the Claude tab he last focused.

Other statuses add to this view. Checking **Completed** while **Active** is on also shows every completed session. Archived sessions stay hidden while a filter is on.